**Q: Apart from the intake form, what else do I get back after giving customer-inquiry-intake an RFQ?**

The skill, part of the Claude for Manufacturing plugin, returns open questions as plain sendable email text and two separate registers. The missing register covers what was never stated: the field, why it matters, and where it should have come from. The ambiguous register covers what was stated more than once: every value with its source, and why the difference matters. You also get a bid/no-bid recommendation with reasoning and the specific constraint violations, marked provisional while questions are open, plus a staleness notice if the reply interval has passed. A customer term that clashes with the plant's standard is flagged, never silently accepted.